**`/compact`, `/clear`, `/rewind`, `/model`, and `/fast` from a subagent view**

`/compact`, `/clear`, and `/rewind` act on the main conversation in Claude Code, even when a fork's or subagent's transcript is open. For that reason, Claude Code asks you to confirm before running any of them from that view. `/model` and `/fast` set the main conversation's model and fast mode, so they don't run from the view at all. A fork is a subagent that inherits the conversation so far.